"AI Fluency: Framework & Foundations" is a course on Claude Academy. Its subject is the development of meaningful collaboration between people and AI. The course does not limit itself to explaining AI as a technology. It concentrates on how a person works together with an AI system, and learners practice that collaboration by working directly with a language model throughout the lessons.